Scripts that map every step ahead of time stop working once the assumptions behind them change, which Anthropic identifies as the weakness of traditional development automation. The alternative it describes sizes up each task as it goes, picks tools to suit the context, checks the outcome and changes course if the first attempt does not succeed. Anthropic's article on transitioning to agentic coding gives these abilities to agentic systems, of which Claude Code is one.